**Q: I've written skills by hand before. When Claude builds one through chat, what is it doing behind the scenes?**

You can check by opening the steps Claude took. There you will see Claude load a skill-creator skill, which it uses to follow best practices for a properly structured skill. Claude then creates the SKILL.md file, the instruction file every skill needs, and organizes any materials you provided. For operations you described that need to happen consistently, it generates code. Finally, Claude packages everything into a skill file. So the conversational route still yields a SKILL.md, your organized materials, and code where needed, with Claude doing the assembly.